A postdoc whose team designs binders against cytokine receptors has an idea for a side project on a viral surface protein and asks whether it can go through the same setup. If her organisation adopted the declared use case template from the Binder Gauntlet guide (Anthropic's anthropics/life-sciences repository), it cannot.

The template's exclusions paragraph, which opens with "We will not", commits the organisation not to design binders, inhibitors or mimics for three groups: toxins; proteins of human, animal or plant pathogens; and any agent or activity that the institution handles under enhanced containment. The same paragraph commits it not to ask for modifications intended to increase the toxicity, transmissibility or host range of anything.

A viral pathogen's protein falls in the second group. The guide says such work must be declared separately for a named project before it starts.